Every Monday, the lead of a customer-review summarizer for restaurants gets the same two questions from her team. How close did last week's traffic come to our API limits? Did the prompt rewrite change how often caching kicked in? She has been answering from guesswork and scattered log lines.

The Console has a view for both questions. On September 5, 2025, Anthropic launched rate limit charts on the Console Usage page, at `console.anthropic.com/settings/usage`. The charts let developers monitor their API rate limit usage and their caching rates over time, so she can compare the days before and after the rewrite. Anthropic renamed the product Claude Console on September 16, 2025, at `platform.claude.com`, and said `console.anthropic.com` would automatically redirect there after January 12, 2026.